"Do I have to tell Claude which project area I'm in on every call?" asks a developer adding visit summaries to a pet-sitting app. She has seen colleagues attach an extra ID to their requests and is about to borrow one of theirs.

The answer on Claude Platform depends on the scope of her Developer API key. Hers is scoped to one workspace, so it works only there, and her Claude API requests can skip the `anthropic-workspace-id` header entirely. Only keys scoped to the organization must send it.

Sending the header with a workspace-scoped key is still allowed, provided it names the key's own workspace. A colleague's ID for a different workspace would put the request outside the key's reach, and the API would return a 404 `not_found_error`. She can leave the header off or fill it with her own workspace's ID.